**Q: Our eval inputs for a Claude app sit in `datasets/invoices/`, outside the flow directory. Does the path rule mean the inputs review page can't show their attached files?**

It can show them, because the boundary moves for this page type. Most custom eval pages accept a data-supplied path only if it resolves inside the flow directory. An inputs review page, where the user checks the eval's inputs, uses the directory the inputs came from as its boundary, which for you is `datasets/invoices/`.

The remaining conditions stay in force. The target has to be a regular file, and the path cannot be a symlink, contain `..`, be absolute or be a URL. An input pointing at `../other/scan.png` is therefore not read, inlined or linked.